**For a progress display I need to know where each page of Claude message batches ends, and auto-pagination hides that from me. What's the lower-level way in C#?**

Work with the page object directly. In the Anthropic C# SDK, a page exposes three members for manual pagination: the `Items` property holds the current page's results, `HasNext` tells you whether another page exists, and `Next` requests it. A full loop looks like this:

```csharp
var page = await client.Messages.Batches.List();
while (true)
{
    foreach (var item in page.Items)
    {
        Console.WriteLine(item);
    }
    // Update your progress display here, once per page
    if (!page.HasNext())
    {
        break;
    }
    page = await page.Next();
}
```

Note that `HasNext` and `Next` are methods, while `Items` is a property. Only `Next` is awaited, and the loop stops when `HasNext()` returns false.